**Replacing a hand-written "keep going" loop**

At a translation agency, Mariam wrapped every Claude call in her own PHP loop. It notices that a turn has stopped and tries to get it going again. The loop is copied across several services and she wants to retire it.

The Anthropic PHP SDK shipped a ready-made piece for this in version 1.25.0 (2026-12-22): `BetaAutoResumeMiddleware`, a middleware that resumes stopped turns. As the Beta prefix shows, it belongs to the SDK's beta features. The same version also gave threads the ability to resume a turn from its token, which is the option for her service that works with threads.

Both arrived alongside support for resumption, which continues a response that stopped at a limit when the `resumption-2026-10-08` beta is sent and `resumption` is enabled. Mariam needs version 1.25.0 or later.